**With Claude's browser use tool, I treat page text as untrusted. But tab titles and download details come from my own code, so those are safe, right?**

No. Your application reports those values, but the page supplies them. With the `browser_toolset_20260801` toolset, treat everything a page supplies as untrusted input, including the metadata you send in a `browser_state` block, the tool-result content block that reports browser details such as tabs and downloads to Claude.

The untrusted values include tab titles, tab URLs, and each download's `url`, `path`, and `error`. Handle them with the same suspicion as the body text of a page, since web content can include text written to manipulate Claude, and passing through your code doesn't change where it came from.